A computer science student named Kwame is building his first Claude Code plugin. He wants one check to fire for two file-changing tools, another for the shell only, and a third with no restriction at all.

That selection is the job of the `matcher` field on each entry in `hooks/hooks.json`. The advanced example in the plugin-structure skill, which ships in the plugin-dev plugin of Anthropic's claude-plugins-official repository, shows three patterns. `"Write|Edit"` matches either of two tools and appears under `PreToolUse`. `"Bash"` matches a single tool and appears under both `PreToolUse` and `PostToolUse`. `".*"` is a catch-all, used on the `Stop` and `SessionStart` events.

```json
"matcher": "Write|Edit"
"matcher": "Bash"
"matcher": ".*"
```

Kwame's three checks map onto these in order: the pipe-separated pair for the file tools, the bare tool name for the shell, and the catch-all for the last.